**Where to send a new memory on Google Cloud (Anthropic managed)**

With a Google Cloud project, a workspace ID and the `memstore_...` ID of a memory store in hand, a client has every value needed to address a request that adds a memory (a text document at a path) on Google Cloud (Anthropic managed). The three values go into one URL, in that order:

```
https://claude.googleapis.com/v1/projects/$ANTHROPIC_GOOGLE_CLOUD_PROJECT/locations/global/workspaces/$ANTHROPIC_GOOGLE_CLOUD_WORKSPACE_ID/invoke/v1/memory_stores/$MEMORY_STORE_ID/memories
```

A POST to this address calls Create a Memory, one of the Claude API's beta endpoints.